**Q: I've written a careful prompt for my Claude support chatbot and it reads well to me. Isn't that enough to know it works?**

Reading it over tells you little. It is hard to know how well a support-chat prompt works until you deploy it in a test production setting and run evaluations on it.

For that reason, Anthropic's Claude customer support guide builds a small application from three pieces: the prompt, the Anthropic SDK for calling the Claude API, and Streamlit, a Python framework, for the user interface. A `ChatBot` class wraps the SDK calls, and a Streamlit chat page sits on top of it. The required packages install with:

```bash
pip install anthropic streamlit python-dotenv
```

With the app running, you can evaluate the chatbot against your success criteria and use the results to optimize the prompt.